**Readiness check says `virtiofsd` is missing. Blocker for the offline Claude Desktop install on Ubuntu?**

No. With the offline Linux package of Claude Desktop on third-party (3P), `virtiofsd` is optional. When a device has no `virtiofsd`, Claude's virtual machine uses the copy inside the package. That holds even if the readiness check flagged `virtiofsd` as missing before you installed.

The confusion comes from the list of packages needed for tasks: it names `virtiofsd` alongside the QEMU and UEFI firmware packages. The exception covers `virtiofsd` only. The offline package doesn't include the QEMU and UEFI firmware packages, so `apt` still installs them from the package mirror that your devices use, and your mirror needs to have them.